Connecting audio after the join, and not as part of it, is the approach that the Zoom plugin's Session Join Pattern example takes for the Zoom Video SDK on Windows. The delegate's `onSessionJoin()` callback does the work by asking the SDK object `g_sdk` for its audio helper and calling `g_sdk->getAudioHelper()->startAudio();`. To leave the connection for that callback, the program prepares the session context before joining so that it neither connects audio nor starts unmuted. The two settings involved belong to the context's `audioOption` field:

```cpp
context.audioOption.connect = false;
context.audioOption.mute = true;
```